It is the morning of a launch at an online grocery service, and Hana, the release manager, has a failing pipeline, a feature that should reach only some customers, and a security review to read. She wonders how much of that list an AI agent could reach.

Her company runs on CloudBees Unify, a DevSecOps platform for building, releasing and securing software. The CloudBees Unify MCP Server, a connector on the Claude marketplace, gives an AI agent direct access to it. Through the connector an agent can inspect components and environments, run and troubleshoot workflows, manage feature flags and their targeting, orchestrate releases, and review security findings and policy results.

Each of Hana's items has a match. The failing pipeline falls under troubleshooting workflows, the limited rollout under feature flags and their targeting, and the review under security findings and policy results.